**Q: What do I have to type to get the math-olympiad skill to kick in?**

According to its description, the math-olympiad skill from Anthropic's anthropics/claude-plugins-official repository activates on ordinary requests. The listed examples are "solve this IMO problem", "prove this olympiad inequality", "verify this competition proof", "find a counterexample" and "is this proof correct". It also activates for any problem that contains "IMO", "Putnam", "USAMO", "olympiad" or "competition math".

The triggers therefore cover both solving a problem and checking an existing proof. A message asking for a proof of a USAMO problem matches, and so does one that pastes an argument and asks "is this proof correct".